# Architecture decision record: a web portal and a desktop spreadsheet

**Context.** The workflow has two stages. Claude collects shipment data from a carrier's web portal, then enters it into a desktop spreadsheet application. We deploy on Claude Models on Google Cloud (Google managed).

**Decision 1: one tool per stage.** The portal stage uses the browser use tool (`browser_toolset_20260801`), which acts on webpages in a browser we run. The spreadsheet stage leaves the browser, so it calls for the computer use tool, which gives Claude control of a full desktop. One body of guidance serves both executors: the computer use advice on action delays, action validation, logging, prompting and screenshot history applies to browser executors as well.

**Decision 2: Messages API.** Claude Managed Agents does not offer the browser use tool, so we call the Messages API.

**Decision 3: confirm the model against the platform.** Browser use is limited to select models, and the lists vary by platform. Ours shares its list with the Claude API, Claude Models on Google Cloud (Anthropic managed) and Microsoft Foundry (hosted on Anthropic). That list has fourteen models:

- Opus: Claude Opus 4.8, 5, 5.5, 5.6
- Sonnet: Claude Sonnet 5, 5.5, 5.6
- Haiku: Claude Haiku 5.5
- Fable: Claude Fable 5, 5.1, 5.2
- Mythos: Claude Mythos 5, 5.1, 5.2

We choose Claude Opus 5.6 for the portal stage.

**Consequences.** A request that declares both tools pays for both. The browser toolset's token figures cover only the browser toolset, and the computer use tool has token costs of its own. The same is true of the bash tool, the text editor tool or a custom tool if we add one, so the budget carries a separate line for each.